A cooking school wants three things from its online classes: a greeting posted in the chat, a recording of the class, and a running transcript of what the chef says. The contractor building the site on the Zoom Video SDK for Web gets a feature client for each job from the main client and makes one awaited call on it.

```javascript
const chatClient = client.getChatClient();
await chatClient.send('Hello!');

const recordingClient = client.getRecordingClient();
await recordingClient.startCloudRecording();

const transcriptionClient = client.getLiveTranscriptionClient();
await transcriptionClient.startLiveTranscription();
```

`send('Hello!')` on the chat client sends a chat message. `startCloudRecording()` on the recording client starts cloud recording, and `startLiveTranscription()` on the transcription client starts live transcription. Each is called with `await` because, as the Zoom plugin's guide puts it, all SDK operations are async.